**Q: If I only have room in my head for one rule about Claude API prompt caching, which should it be?**

Remember that caching is a prefix match on exact bytes. For each `cache_control` breakpoint (the marker `{"type": "ephemeral"}` on a content block), the cache key is derived from the rendered prompt from its start up to that breakpoint. One differing byte at position N invalidates every breakpoint at position N or later.

Picture three breakpoints: A at the end of the system prompt, then B and C further along in `messages`. Change a character between A and B, and both B and C are invalidated, although the text near C is identical. A is unaffected, because its prefix ends before the change. The other caching advice follows from this single invariant.